To rejoin a Claude Managed Agents session (beta), a C# client connects before it looks back. A stream delivers only later events, so the new one is opened first; the session status is read next and the past events last. One set of type patterns serves both feeds, as `.Value` has the same types in each. The past events come from `events.List`.

```csharp
var events = client.Beta.Sessions.Events;
using var stream = await events.WithRawResponse.StreamStreaming(session.ID);
var status = (await client.Beta.Sessions.Retrieve(session.ID)).Status;
await foreach (var item in (await events.List(session.ID)).Paginate())
{
    if (item.Value is BetaManagedAgentsAgentCustomToolUseEvent call)
        Console.WriteLine($"{call.ID} {call.Name}");
}
```